An organization that keeps its databases, business calculations and unstructured documents in a Databricks workspace can let Claude work with all three directly. The feature for this need is Claude's Databricks integration, which reaches internal data by way of Unity Catalog. A team could use it to have Claude analyze database tables, execute the company's own calculation logic, and find relevant documents such as research reports or technical documentation.